A comma-joined value puts several values under one header name, and it is how the `anthropic` Python SDK 1.x expects them to be sent. Spelling the name in two casings to obtain two header lines has stopped working, since names now match case-insensitively and the later entry alone is kept.

```python
# 1.x keeps only "beta"
client.with_options(default_headers={"X-Team": "alpha", "x-team": "beta"})

# 1.x sends both values
client.with_options(default_headers={"X-Team": "alpha,beta"})
```